**The Claude apps gateway's spend-limit check** was improved for load in Claude Code 2.1.274: it now takes one database round trip where it used to take four, so fewer checks time out on a busy gateway. The release also added `enduser.sub` to the telemetry that Claude Desktop and Cowork send through a Claude apps gateway. That attribute holds the IdP (identity provider) subject.